When a resumed Claude Code session isn't taken back into its worktree, one possible cause is that the directory couldn't be confirmed as distinct from the main checkout. Claude Code confirms this from git metadata when the worktree was made with git. Lacking that metadata isn't an automatic failure: a worktree built by a `WorktreeCreate` hook, for example, may be accepted, though certain cases remain refused. This verification step precedes the return to the worktree on resume, and failing it means no re-entry.